**Why Cowork won't save into a hidden folder on a Mac**

Priya, a designer, asks Claude to operate a text editor on her Mac and save a notes file into one of Homebrew's folders. The file isn't saved there, and a request to give the document a hidden name fails too.

This is intended behavior of computer use in Cowork, the Claude Desktop feature in which Claude works apps on the screen. Claude Desktop v2.42304.0 (2026-10-15) changed computer use on macOS so that it no longer saved files into hidden or protected folders, such as Homebrew's folders and shell start-up locations. The same release stopped it from giving a document a hidden or otherwise protected name.

Priya should ask for an ordinary, visible folder and an ordinary file name. If the notes belong in the protected location, she can move or rename the file herself afterward.